Teams that want agents working for hours at a time, with AWS running the service and handling the data processing, gained an option in Anthropic's announcement at AWS re:Invent. The offering was in public preview at the time of that announcement. It covers both building such agents and running them, and its name is Claude Managed Agents for Amazon Bedrock.